A credential, URL or piece of personal data that appears in a prompt or a tool result's text is not masked when a Claude Enterprise organization retrieves a local session transcript. Prompts, assistant text, tool calls and tool result text come back as sent, with size truncation as the exception, because the transcript is rebuilt from the Claude API calls captured while the session ran on the user's machine. Handle as sensitive the output of this Compliance API route, `GET /v1/compliance/apps/sessions/local/{session_id}/messages`.